**`EnvironmentWorker` and signal handling**

`EnvironmentWorker`, the SDK worker for self-hosted Claude Managed Agents environments, installs no signal handlers. You wire SIGTERM and SIGINT to cancellation yourself: abort the `signal` in TypeScript, cancel the context in Go, or cancel the task running `run()` or `handle_item()` in Python. In Python, where `task` is that asyncio task:

```python
loop = asyncio.get_running_loop()
for signum in (signal.SIGINT, signal.SIGTERM):
    loop.add_signal_handler(signum, task.cancel)
```

For a graceful stop, send SIGTERM and allow at least 30 seconds before any hard kill.